A mobile developer at a fitness studio chain is wrapping the company's chat bot inside its Android and iOS apps. He has handled the chat events already and asks what extra work the phone versions need. The virtual-agent skill of the Zoom plugin, a partner-built Claude plugin in anthropics/knowledge-work-plugins, has a lifecycle step specifically for mobile wrappers around Zoom Virtual Agent: the app forwards bridge events.

Bridge events belong with the native bridge for Android/iOS, which the skill lists as an optional layer of the architecture. The skill names three kinds to forward: `support_handoff`, exit and URL commands. This is step six of seven. It follows the step where the app reacts to `open`, `close`, `engagement_started` and `engagement_ended`, and it precedes ending the session with `endChat`. His task list gains three forwarding items, one for each kind.